**Decision guide: which Product Pricing for Etsy skill fits the question?**

Product Pricing for Etsy, a plugin in the Claude marketplace, splits its work into skills, each intended for particular questions from Etsy sellers. Four of them are matched below to the questions their descriptions name.

**"What does Etsy take from this order, and how much do I keep?"** This is the job of calculate-etsy-fees. It calculates all Etsy fees and the profit for an order, by country. The fees it covers are listing, transaction, payment processing, regulatory and Offsite Ads fees.

**"Why did Etsy charge me this, and what does this fee line mean?"** Questions about charges belong to explain-etsy-bill. The skill explains the fees and charges on an Etsy payment account or monthly statement, totals them by type, and shows what remains.

**"I want to offer free shipping."** Here the match is free-shipping-price, which works out the Etsy price when shipping is included in it. It shows the effect of free shipping on profit in two cases: one item, and several items in a single order.

**"Why is the fee on this order so high?"** The description of offsite-ads-check lists this question, along with questions about Offsite Ads fees and about opting out. The skill shows what Etsy's Offsite Ads fee does to an order's profit, and it explains the 12% and 15% rates.

Offsite Ads therefore appears in two skills: calculate-etsy-fees counts it as one of five fee types, while offsite-ads-check concentrates on that fee.